A graduate student in climate modeling has a simulation output far too big to analyze on his laptop. His department runs a shared cluster, and he also has an account of his own with Modal. Where could the heavy work go? Claude Science, the app for research work that Anthropic put into beta on June 30, 2026, names two destinations for large analyses. One is the lab's own HPC cluster (HPC stands for high-performance computing), reached over SSH, the protocol for secure remote login. The other is the user's Modal account. Either way the job lands on compute that is already in use, and Claude drafts a plan and asks before reaching new resources.